**Decision guide: which Botify skill fits the request?**

The Botify plugin for Claude contains two skills, botify-mcp and botify-tables-sql. Both work through Botify MCP, the MCP (Model Context Protocol) connection that exposes Botify's tools to an AI assistant, but they handle different jobs. The questions below separate them.

*Is the user working on the Botify MCP at all?* In that case botify-mcp applies. Its description says to use it whenever the user is on the Botify MCP, and its first job is to guide Claude in calling Botify MCP tools correctly.

*Does the request involve running one tool on many URLs?* That is also a stated trigger for botify-mcp. The skill fans the tool out with batch_run, meaning the tool is applied across the whole set, so that lists of URLs or rows never enter the conversation.

*Does the request need data from Botify's data warehouse?* Then botify-tables-sql is the match. It queries crawl data, logs, Search Console data and AI visibility data. Access goes through the Botify MCP tables_* tools, and the SQL dialect is BigQuery Standard SQL.

*Is the goal SEO or GEO work based on query results?* The botify-tables-sql skill covers this as well, since it goes beyond running the query and applies the results to search engine optimization (SEO) and Generative Engine Optimization (GEO).

The distinguishing identifiers are batch_run for botify-mcp and tables_* for botify-tables-sql.